**Is there a way to fence in the shell commands Claude Code runs? I'm on WSL2, a coworker is on a Mac.**

Claude Code has a Bash sandbox that works for both of you. The `sandbox` settings key isolates Bash commands from your filesystem and network on macOS, Linux and WSL2. Underneath it, `sandbox.enabled` is the key that turns Bash sandboxing on for those same three platforms.

Both `sandbox` and `sandbox.enabled` can go in any settings file. You could set them in your user file at `~/.claude/settings.json`, in the project's `.claude/settings.json`, or in `.claude/settings.local.json`. An organization can also deploy them through managed settings.